Passing `--web` turns the `ant` process into a local server for the Claude Console's session viewer. `ant beta:sessions connect` (`ant` CLI 1.32.0 or later) serves it on `127.0.0.1`, accepts no connections from other machines, and runs until Ctrl+C. With `--no-browser` added, the URL is printed but no browser opens:

```bash
ant beta:sessions connect sesn_011CZkZAtmR3yMPDzynEDxu7 --web --no-browser
```

The page for the Claude Managed Agents session sends requests only to the local `ant` process, which makes the API requests, so credentials never leave the CLI.